**Paging through an MCP server's skills**

A Model Context Protocol (MCP) server using the Skills extension does not have to return its skill listing in a single response, since `skills/list` supports both pagination and caching. A client that stops after the first response may therefore miss later pages. To continue, it sends a follow-up request with `params.cursor` set to a value taken from the previous response, and the field that carries this value is `nextCursor`.